**How to prepare for a test of sign-up from your connector**

This checklist is for developers who use signing in with Claude (beta) on Claude Platform and want to test the **Continue with Claude** dialog box, which Claude shows to people who add a connector. "The app" means the OAuth app that your live server uses, not your test app.

1. **Pick a tester account.** It must be a Claude account that can add connectors. Choose a Free, Pro, Max, or Ultra plan if you can. On a Team or Enterprise plan, the test might be blocked, or it might add the connector for the whole organization.
2. **Check your own user records.** Your product must have no account with the tester's email address, so that the test creates a new one.
3. **Use a logged-out browser.** It must not be logged in to your product.
4. **Read the Who can link value** on the app's **Settings** tab. If it says **Test users only**, do three things before deploying: add the tester's email address to **Test users**, show the Claude sign-in button only to test users (checking a cookie is one way), and confirm that your login page recognizes the browser as a tester's. Without the button restriction, every visitor to your login page sees a button that fails for them.
5. **Deploy** to the authorization server that your listing uses.
6. **Open the test page.** On the app's **Settings** tab in the Claude Console, find the connector under **Connectors**. Click **Test sign-in** on its row to test as your Console account. For any other account, select **Copy test link** from the row's menu and open the link as that account.